A gameplay programmer named Oyelaran is chasing a bug in an inventory feature that spans several files and many commits. Reading diffs tells him what each edit did. He needs to know what the developers discussed with Claude Code while making those edits.

The Diversion plugin for Claude Code includes a slash command for this:

```
/ask
```

The `/ask` command investigates the AI conversations behind commits, files or features. It hands the work to a sub-agent, which blames files to find the commits that touched them, walks the commit log, and fetches the linked Claude Code transcripts for any commits it discovers along the way. Oyelaran can point it at the inventory feature, and it gathers the recorded conversations tied to that history. Session recording in the plugin is off by default and has to be turned on by the user.